Desktop Commander, an MCP (Model Context Protocol) server offered as a plugin in the Claude marketplace on claude.com, includes file operations among its functions. According to its marketplace listing, those operations extend across seven kinds of content: text, code, PDF, DOCX, Excel, images, and structured data. File handling sits alongside the plugin's other two listed areas, which are terminal commands and process management.